Because lawyers differ in expertise and focus, Anthropic went beyond the initial Claude legal plugin it launched in early 2026 and aligned plugins to more specific practice areas. Nine carry practice names: Commercial Legal, Corporate Legal, Employment Legal, Privacy Legal, Product Legal, Regulatory Legal, AI Governance Legal, IP Legal, and Litigation Legal. Law Student, Legal Clinic, and Legal Builder Hub complete the set. That makes twelve installable packages in total, all listed in the product overview of Anthropic's Claude for the legal industry guide.